The infrastructure lead at a video game studio manages every AWS resource with Terraform. She is setting up an S3 bucket to hold safety data from the studio's Claude-powered player support tool, and she wants some way to know whether the setup is right.

The Claude Console's **Connect storage** dialog, used for customer-owned storage under Enterprise Frontier Safeguards (EFS, in beta), covers both needs. Its **Create in AWS** step offers three options: **CloudFormation**, **Terraform**, and **Your own tooling**. She selects **Terraform** and creates the resources in the studio's account. Someone who has already run this step's file can go straight to the test.

Next, she clicks **Test setup**. Anthropic checks the bucket, its key, and the roles for Sealed Safety Data, the data that EFS keeps in the bucket, and lists anything that needs fixing.